**Q: What do the red `!` and yellow `?` next to some of my tools mean in the MCP Inspector TUI? I figured they were failed calls.**

They describe the tool's schema rather than past calls. The MCP Inspector's terminal interface flags any tool in the list whose schema has a portability problem, and the symbol tells you which kind.

A red `!` marks a construct that a shipping client refuses. A yellow `?` marks a construct that is handled unevenly. To see what triggered the mark, look at the details pane for that tool on the Tools tab (`t`), which lists each finding together with a suggested fix.